`build-zoom-team-chat-app` is a reference skill in the partner-built Zoom plugin, a Claude plugin kept in Anthropic's `knowledge-work-plugins` repository on GitHub. The skill supplies background for Zoom Team Chat integrations such as user-scoped messaging, chatbots, rich cards, buttons, slash commands and chat webhooks. Its list of common use cases is divided into four categories: notifications, workflows, integrations and automation. Each category comes with four examples; server monitoring alerts fall under notifications, and approval requests fall under workflows.